Delete project has three retry rules, and only the first one that matches applies. They cover any call that does not return 200 for a project in claude.ai's new projects experience, through the Compliance API (Claude Enterprise only):

1. The response has the `x-should-retry: false` header: do not repeat the call.
2. The call timed out or returned a 5xx status: repeat it with backoff, meaning longer waits between attempts.
3. The status is 429: wait at least `retry-after` seconds, repeat the call, and back off if the 429 recurs.